Production-ready serverless functions, complete with error handling, test coverage and documentation, were the target that Twilio product director Michael Carpenter set for AI-assisted development. Prototypes did not count. Whether AI could write code was, in his view, already settled; his open question was "how do you structure AI collaboration to produce work you'd actually ship?" That question was the starting point for the system he built with Claude Code, the Feature Factory.